**Stricter or looser than recommended**

A setting can sit on either side of its recommended value, and Claude's Security posture results name each side for automatic controls. Tighter than recommended yields `exceeds_baseline`; an exact match yields `matches_profile`; a value that meets the recommendation yields `passed`. A value that is more relaxed counts as a failure: the Compliance API rates it `failed` and the page shows Failed. Its `status` is `review`, a word that should not be confused with the unrelated attestation state `review_due`.